The `ai-tool-handoff` skill, part of the corporate-legal plugin in Anthropic's claude-for-legal repository, does not decide the trust level for Luminance or Kira output. The trust level determines how much of the tool's output gets checked: use as-is, spot-check, or full re-review. It is stored in `~/.claude/plugins/config/claude-for-legal/corporate-legal/CLAUDE.md` and is set at cold-start, the plugin's first-run interview, based on the team's experience with the tool.